A home-renovation planner stamps the current time onto every past message whenever it rebuilds a conversation for the next call. The first exchange with Claude Sonnet 5.6 succeeds, and later ones fail with 400 errors.

The restamping is the problem. Responses from Claude Sonnet 5.6 can include `thinking` blocks, the content blocks produced by the model's reasoning, and this app returns them in later Messages API requests. When thinking blocks are sent back, everything before them has to stay unchanged. A refreshed timestamp in an earlier user message is a change, and any such edit can cause a 400 error.

The developer stores each turn exactly as it was first sent or received and replays it untouched, adding new information such as the current time only in the newest message. In tool-use loops, each `thinking` block goes back unchanged too, including empty ones.